**Our CI pipeline already holds a Claude key scoped to the staging workspace. Could it also spin up and tear down workspaces for test runs?**

Not with that key. Workspaces and organization members are managed at the organization level through the Admin API, which is how you create, list and archive workspaces and change membership from code. Keys scoped to a single workspace, workspace keys included, don't work on those endpoints.

Give the provisioning step an organization-level credential: a Console Admin API key, an access token with the `org:admin` scope, or a personal or service account key scoped to the organization. On Claude Platform on AWS and Claude Models on Google Cloud (Anthropic managed), use that platform's base URL and credentials. Tearing down means archiving, which can't be undone.